Three scopes can authorize reading a single Plugin in a Claude Enterprise organization. `read:plugins` and `read:org_audit` work on an Admin API key, and either one is enough. `read:compliance_org_data` works on a Compliance Access Key, but it is not accepted unless the Compliance API is enabled. These are the credentials for the Claude Plugins API's Get Plugin endpoint, `GET /v1/organizations/plugins/{plugin_id}`, which is unavailable to Claude Console organizations and to organizations with HIPAA readiness enabled.